A developer of a warehouse scheduling tool wants Claude Sonnet 4.6 to think before it answers. His code uses the OpenAI Python SDK aimed at the Claude API through Anthropic's OpenAI SDK compatibility layer, and he finds no argument on `create` for this.

None exists, since the OpenAI SDK defines no `thinking` parameter. The setting goes in as an extra field of the request body, through `extra_body`:

```python
import os

from openai import OpenAI

client = OpenAI(
    api_key=os.environ.get("ANTHROPIC_API_KEY"),
    base_url="https://api.anthropic.com/v1/",
)

response = client.chat.completions.create(
    model="claude-sonnet-4-6",
    messages=[{"role": "user", "content": "Who are you?"}],
    extra_body={"thinking": {"type": "enabled", "budget_tokens": 2000}},
)
```

The `budget_tokens` value must be 1,024 or more and lower than `max_tokens` or `max_completion_tokens`, whichever is set. On Claude 5 and later models and Claude Mythos Preview, thinking is already on by default, so he would omit the field there.